**How long do Claude Managed Agents transcripts stick around, and who has to clean them up?**

They persist until you delete them. Claude Managed Agents is a stateful resource, and that persistence is why Legacy zero data retention (Legacy ZDR) does not cover it. Legacy ZDR means Anthropic does not store prompts or responses at rest after the API response is returned, apart from legal or misuse-related needs, and a stored session transcript doesn't fit that arrangement. Having Legacy ZDR on your organization leaves the deletion to you.

Self-hosted Claude Managed Agents is the exception to the exclusion, because in that setup you store the transcripts yourself.